**Credentials for List Plugin Installation Settings**

List Plugin Installation Settings (`GET /v1/organizations/plugins/{plugin_id}/installation_settings`) in the Claude API's Plugins API accepts two types of key. An Admin API key works if it has the `read:plugins` scope or the `read:org_audit` scope. A Compliance Access Key works if it has the `read:compliance_org_data` scope, and that scope is accepted only while the Compliance API is enabled. The Plugins API is limited to Claude Enterprise organizations without HIPAA readiness enabled.